**Five minutes without bytes in Claude Code**

On a provider such as Microsoft Foundry or Google Cloud's Agent Platform, Claude Code aborts a request after a default of 5 minutes with no incoming bytes, and time spent waiting for response headers is included. This limit doesn't apply to the direct Anthropic API, to Claude Platform on AWS, or to Amazon Bedrock when `CLAUDE_ENABLE_BYTE_WATCHDOG_BEDROCK=1` is set, unless `API_FORCE_IDLE_TIMEOUT` overrides that (`1` enables it everywhere, `0` disables it). Among Claude Code's four streaming timers, this one is the body idle timeout.